**Q: My understanding is that the Verisk XactRestore plugin only lets Claude look up prices, and I'd still build the estimate by hand. Have I got that right?**

No, it goes beyond lookups. Through the Verisk XactRestore plugin in the Claude marketplace, Claude can do four kinds of work inside XactRestore workflows: create rooms, add and adjust line items, apply Quick Estimates, and surface pricing details. Only the last of those is a price lookup, while the other three are part of building or refining the estimate. The listing also says this happens "while keeping contractors in control of every change." That statement about control is the listing's own claim about how the plugin works for restoration and remodeling professionals.